**Questions a budget owner asks about fallback credit**

*What is it?* Fallback credit is a beta feature of Claude Platform, enabled with the beta header `fallback-credit-2026-07-01`. If a supported model such as `claude-sonnet-5-6` refuses a request, the refusal can carry a credit token. A retry on a second model, called the fallback model, redeems that token, so the developer doesn't pay twice to cache the same conversation.

*Is there a fee for using it?* No. The feature adds no charge of its own.

*Which price does it change?* It changes one. Tokens that the refused request read from its cache are billed on the retry at the fallback model's cache read price, where they would otherwise be billed at its cache write price. Cache read prices differ by model, so an estimate has to use the price of the model that serves the retry. All other parts of the retry cost the usual model prices.

*Which write price is the credit measured against?* The credit values the cache at the 5-minute write price.

*Do we get money back for the refusal?* No. The credit refunds neither the refused request nor any server tools that ran before the refusal.

*Are we charged when the API rejects a retry?* A rejected retry isn't billed.

*A retry went through at the normal price. Can the credit be applied afterward?* It can't. Once a retry has been served at the normal price, it is never credited later, so a forecast should treat that cost as final.